**Q: My role spec got approved and now I need the public job posting. I looked through the HR plugin in Claude Cowork and assumed /interview-prep was only for interview questions. Which skill should I use?**

Despite the name, `/interview-prep` is the one to look at. In the Human Resources plugin for Claude Cowork, that skill is listed as "Draft the external job description from an approved role spec." Its input is the approved spec you already have. The skill that produces a spec in the first place is `/recruiting-pipeline`, which runs the hiring-manager intake and writes a complete role specification. Both belong to the same plugin, which may not be available yet if your admin manages plugins.